**Q: What does an empty `availableModels` list do in Claude Code? I've got `enforceAvailableModels` on too.**

An empty allowlist blocks named model selections, so users can't choose a model by name. It also makes your second key do nothing: with an empty list, `enforceAvailableModels` has no effect. Your configuration looks like this:

```json
{
  "availableModels": [],
  "enforceAvailableModels": true
}
```

Here the `true` changes nothing. `enforceAvailableModels` exists to extend the allowlist to the Default option in the `/model` picker, and it works only alongside a non-empty `availableModels` list in managed settings. If you want Default constrained to models you chose, put at least one entry in the list, such as `"sonnet"` or `"haiku"`.